# How to clear chat history in Claude for Outlook

Claude for Outlook, the Outlook add-in for Pro, Max, Team, and Enterprise plans, keeps your chat history locally in your browser using IndexedDB, a browser storage mechanism. The history is not synced across devices or browsers. It is also tied to a combination of three things: the add-in surface, your user ID, and your organization ID. Your Excel conversations and your Outlook conversations are therefore separate histories.

## Ways to remove the local history

1. **Clear it from Settings.** You can clear all chat history from Settings at any time. This also deletes what Claude has learned about your writing.
2. **Sign out of Claude in Outlook.** Signing out deletes both the chat history and what Claude has learned about your writing.
3. **Clear your browser data.** The local store is cleared along with it.

Because nothing is synced, each of these acts on the browser and device where you do it. Repeat the step anywhere else you have used the add-in.

## Steps that leave the history in place

Reinstalling the add-in does not remove chat history. Switching between Claude add-ins does not remove it either.

## What clearing does not reach

If you sign in with a Claude account and connect directly to Anthropic, the add-in sends your conversations to Anthropic. That includes the mailbox and calendar content Claude reads and the files you attach. Clearing chat history affects only the browser's copy, so the messages and attached files that Anthropic keeps are not deleted when you clear it.